# Phrasebook: Managed Agents Names Across Python, TypeScript and Go

Developers who move between SDK languages on Claude Managed Agents (beta) can use this phrasebook for names that are hard to guess. Python and TypeScript methods live under `client.beta`, and Go methods under `client.Beta`.

**"I want to watch a session's events as they arrive."**
Python and TypeScript say `sessions.events.stream`. Go says `Sessions.Events.StreamEvents`. A direct translation to `Stream` is wrong. Thread events follow suit, with `sessions.threads.events.stream` becoming `Sessions.Threads.Events.StreamEvents`.

**"I want to attach a resource to a session."**
The verb is `add` in every language: `sessions.resources.add` in Python and TypeScript, `Sessions.Resources.Add` in Go. The `create` verb used for agents, sessions and vaults does not apply here.

**"I want the worker for my self-hosted environment."**
The class is named `EnvironmentWorker`, and its location varies:

| Language | Import from |
| --- | --- |
| Python | `anthropic.lib.environments` |
| TypeScript | `@anthropic-ai/sdk/helpers/beta/environments` |
| Go | `anthropic-sdk-go/v2/lib/environments` |

**"I already have a client object and would like a worker from it."**
Call `client.beta.environments.work.worker(...)`. This method is a factory, meaning that it constructs an object and hands it back, and the object is an `EnvironmentWorker`. It is not a second kind of worker, so code that receives its result is dealing with the class listed in the table.

**"What else is under `environments.work`?"**
Three more client methods for self-hosted environments share that namespace with `worker`: `poller`, `stats` and `stop`.